**Glossary: four terms for deleting a project through the Compliance API**

These terms apply to Delete project, the Compliance API endpoint that removes a claude.ai project, when its target is in the new projects experience. The endpoint is open to Claude Enterprise organizations only and needs a Compliance Access Key with the `delete:compliance_user_data` scope.

**Blocking session.** A session whose presence makes Delete project refuse the request with 409 Conflict. The session of a thread connected to the project owner's computer is one example. Size can produce the same refusal: a project holding more than 5,000 sessions can also be turned away with a 409.

**Refused delete.** The outcome of a 409 caused by a blocking session. The call removes nothing, so the project still has everything it had before the request.

**Partial delete.** The state of a project that has lost some of its sessions although the call did not succeed. Two responses can accompany it: a 429, and a 503 that carries no error code. Sessions removed before such a response stay deleted. This is the practical difference from a refused delete: after a blocking-session 409 nothing is gone, whereas after a 429 or a codeless 503 part of the project may be.

**Pre-upgrade session.** A session that dates from before a classic project was upgraded to the new projects experience. Up to the moment of the delete, the Compliance API lists such sessions under the new project. Being listed there does not guarantee removal, because they can remain after Delete project has run.